A wrapper script at a film-subtitling studio fetches a token and drops it into an environment variable before each infrastructure run. A new hire wonders whether passing the token this way changes what it can manage.

For the Anthropic Terraform provider on the Claude API, the token's origin decides the answer. A token placed in `ANTHROPIC_AUTH_TOKEN`, or in the provider block's `auth_token` argument, counts as the credential that it came from. If it came from a login with `--scope org:admin`, it follows the rules for that login: it can manage organization resources such as `anthropic_service_account`, but it lacks the default scopes that Claude Managed Agents resources need.

A token obtained through the federation environment variables counts as a federation profile. Its rule then needs `workspace:developer` for Managed Agents resources, or `org:admin` for organization resources.